Over several months, a grant writer named Tobias built up three collections of files and instructions in Claude chat, one for each foundation. He now wants to run tasks on that material in Claude Cowork and has started copying the instructions over by hand.

The "Import from project" option, one of the ways to create a classic Cowork project, does the transfer for him. After he selects it, a "Search projects in Chat…" field appears. Clicking into the field shows a drop-down of recent projects, and typing searches all of them. Tobias picks one chat project, names the new Cowork project, chooses where to save it on his computer, and clicks "Create". The chat project's files and instructions are transferred into a new Cowork project.

Bulk upload is not supported, so he repeats these steps for each of the three.